**Decision guide: Hosted on Azure or Hosted on Anthropic for Claude in Microsoft Foundry**

Each Claude deployment in Microsoft Foundry uses one of two hosting options. Both are Anthropic-operated services; they differ in whether inference runs on Azure infrastructure or on Anthropic infrastructure. Three questions help settle the choice.

*Which model do you need?* Eight models offer both options: Claude Opus 5.5, Opus 5, Opus 4.8, Sonnet 5.6, Sonnet 5.5, Sonnet 5, Haiku 5.5 and Haiku 4.5. The following exist only hosted on Anthropic: Claude Fable 5.2, 5.1 and 5; Claude Mythos 5.2, 5.1 and 5 (limited availability); Claude Opus 5.6, 4.7, 4.6 and the deprecated 4.5; and Claude Sonnet 4.6.

*Which features does the app call?* Choose Anthropic hosting if you rely on code execution, Agent Skills, programmatic tool calling or the Files API. A deployment hosted on Azure rejects such requests with `400 Bad Request`, and it does so by design. Claude Code recognizes Azure-hosted deployments and adjusts its feature set without your help.

*Which web tool versions do you send?* Azure hosting stops at the basic versions, `web_search_20250305` and `web_fetch_20250910`. Dynamic filtering, response inclusion and cache bypass are therefore unavailable there, and a later version draws the same 400 error. Newer versions call for a deployment hosted on Anthropic.

One difference produces no error at all: on a deployment hosted on Azure, images returned by MCP tools are replaced with text. Weigh this if your MCP tools return images.